**Can someone show a full example of an MCP server answering a request to list its prompts?**

Here is a complete `prompts/list` response for Model Context Protocol (MCP) version 2026-07-28:

```json
{
  "jsonrpc": "2.0",
  "id": "list-prompts-example",
  "result": {
    "resultType": "complete",
    "prompts": [
      {
        "name": "code_review",
        "title": "Request Code Review",
        "description": "Asks the LLM to analyze code quality and suggest improvements",
        "arguments": [
          {
            "name": "code",
            "description": "The code to review",
            "required": true
          }
        ],
        "icons": [
          {
            "src": "https://example.com/review-icon.svg",
            "mimeType": "image/svg+xml",
            "sizes": ["any"]
          }
        ]
      }
    ],
    "nextCursor": "next-page-cursor",
    "ttlMs": 600000,
    "cacheScope": "public"
  }
}
```

The server offers one prompt, `code_review`, which has a required `code` argument and an SVG icon. The `nextCursor` token indicates that more prompts may be available, `ttlMs` asks the client to consider the list fresh for 600,000 milliseconds, and `cacheScope: "public"` lets any client or intermediary cache it across authorization contexts.